**Q: My DCF spreadsheet filled up with #REF! after I added a few header rows. I assume that's a number-formatting issue?**

Formatting is not the usual culprit for that error. The DCF Model Troubleshooting Guide in the dcf-model skill of Anthropic's anthropics/financial-services repository says #REF! errors are usually caused by formulas referencing the wrong rows after headers were inserted, which matches what you describe. The guide offers two remedies: rebuild the formulas with correct row references, or start over following layout planning. For prevention, it advises: "Define all row positions BEFORE writing formulas". Number formatting is what the same guide tells you to check for a different error, #VALUE!.